# Checklist: what a Claude Enterprise security scan leaves unchecked

Skill and plugin security scanning, available on the Claude Enterprise plan, looks for signs of misuse in new versions of skills and plugins. An administrator reviewing the organization's collection can ask four questions to find the items that the organization's scan has not covered.

**1. Was this version in place when scanning was turned on?** Then it was not scanned. Enabling the feature does not reach back to existing versions. They go on working until an upload, edit, or sync replaces them, and Claude scans that replacement.

**2. Is it a skill created with Claude and saved before November 13, 2026?** Such a skill falls outside the scan. It keeps working, and its next version gets scanned.

**3. Does the plugin come from an Anthropic or partner catalog?** The organization's scan excludes these plugins. While scanning is on, the **Inventory** tab labels them **Not scanned**.

**4. Is it an MCP server?** MCP servers are not scanned.

The first two exclusions end with the next version of the item. The last two depend on where the item comes from or what kind of item it is.

**Where to look.** People who manage the organization's plugins see scan results in **Organization settings**, on the **Inventory** tab or the **Plugins** page, and also under **Requests**.